"Which settings can I actually change?" asks the developer of a release-automation bot. The bot calls many tools, and the application answers its slow build jobs with `status: "running"`. Old output is crowding the conversation.

Tool result clearing, the `clear_tool_uses_20250919` strategy of Claude API context editing (beta header `context-management-2025-06-27`), removes old tool results on the server. It has five options:

- `trigger`: the threshold at which clearing starts
- `keep`: how many recent tool use/result pairs remain
- `clear_at_least`: the minimum tokens to clear, or the strategy is skipped
- `exclude_tools`: tool names that are never cleared
- `clear_tool_inputs`: whether call parameters are removed too

One exception holds regardless of configuration. A tool call answered with `status: "running"` is not cleared by any of these options, and neither are that call's results, so the bot's build calls answered that way stay in context.